**The Grafana Cloud Plugin for Claude: An Overview**

Grafana Cloud is one of the plugins listed in the Claude marketplace. Its listing sums up the purpose in one line: "Query metrics, logs, and traces and manage dashboards and alerts." The plugin connects Claude directly to a user's Grafana Cloud stack. Over that connection, Claude can query four kinds of data (metrics, logs, traces, and profiles), investigate incidents, and act on dashboards and alerts.

The architecture matters to anyone deciding how much setup to expect. According to the marketplace listing, all of this work passes through a single hosted MCP endpoint, and no self-hosting is required. The endpoint is the one address through which Claude reaches the plugin's tools, and the user does not have to run it.

Hosting is handled, but access still has conditions. Three must be met:

1. The user must have a Grafana Cloud account.
2. An administrator must accept the Grafana Assistant terms and conditions.
3. The user must hold the Assistant Cloud MCP User role. Users with Editor or higher have this role by default.

Of these, the second depends on another person unless the user is an administrator. The third may already be satisfied, since an Editor has the role without any extra assignment.